To give one workspace its own rate-limit values for a rate-limit group, or to remove values that were set earlier, send a POST request to `/v1/organizations/workspaces/{workspace_id}/rate_limits/{rate_limit_id}` on the Claude API. One call acts on one rate-limit group in one workspace, and both setting and clearing overrides go through it. The name of this endpoint is Set Workspace Rate Limits.